# Worked example: artifact and workspace settings for Claude Desktop in JSON

An administrator deploys Claude Desktop through bootstrap remote configuration and wants Live Artifacts, Claude in artifacts, design systems and the iOS Simulator allowed, with artifact connectors, the project coordinator and persistent write approvals off. The JSON looks like this, with the two integers still to be filled in:

```json
{
  "artifacts": {
    "liveEnabled": true,
    "claudeEnabled": true,
    "connectorsEnabled": false,
    "designSystems": {
      "enabled": true
    }
  },
  "codeSurface": {
    "iosSimulatorEnabled": true
  },
  "mcp": {
    "writeToolsAlwaysAllowEnabled": false
  },
  "workspace": {
    "projectCoordinatorEnabled": false,
    "vmDiskSizeGB": "<integer>"
  },
  "autoUpdate": {
    "idleRestartHours": "<integer>"
  }
}
```

A colleague who deploys by plist or registry needs the MDM key names, along with the release that introduced each one.

**Added in v18.57950.1 (2026-12-08), whose notes also cover 18.57950.0**

- `liveArtifactsEnabled` (boolean) is `artifacts.liveEnabled`.
- `autoUpdaterIdleRestartHours` (integer) is `autoUpdate.idleRestartHours`, the auto-update hold while Claude is in front.
- `projectCoordinatorEnabled` (boolean) is `workspace.projectCoordinatorEnabled`. It shipped in 18.57950.1 and was absent from 18.57950.0.

**Added in v19.9903.0 (2026-12-10)**

- `artifactsClaudeEnabled` (boolean) is `artifacts.claudeEnabled`.
- `artifactsConnectorsEnabled` (boolean) is `artifacts.connectorsEnabled`.
- `artifactsDesignSystemsEnabled` (boolean) is `artifacts.designSystems.enabled`. It was beta in this release and left beta in v19.28495.1 (2026-12-15).
- `iosSimulatorEnabled` (boolean) is `codeSurface.iosSimulatorEnabled`.
- `mcpWriteToolsAlwaysAllowEnabled` (boolean) is `mcp.writeToolsAlwaysAllowEnabled`, which allows persistent approvals for write tools.
- `coworkVmDiskSizeGB` (integer) is `workspace.vmDiskSizeGB`, the workspace VM disk size. Its newer name is `workspaceVmDiskSizeGB`. Both names work from 19.28495.0 on, while earlier versions read only the old one.

The newest keys in this example first shipped in v19.9903.0.